A charter school's academic director would like handouts from different classrooms to share one look. A busy teacher on her staff has the opposite worry: being quizzed about styles before getting any worksheets.

Anthropic's `k12-lesson-differentiation` skill, which adapts a lesson into tiered versions, handles both with a short rule in `rendering/claude-artifact.md`. The rule concerns the Design canvas, where a lesson's printable US-Letter pages are laid out. Claude is told to use a design system in two cases: when one is marked as the default, or when the teacher names one. In any other case the instruction is "don't ask about one."

The director's teachers get the shared look if a design system is marked as the default or if they name it in their request. A teacher with neither gets no question about it.